**A finished task flips back to running**

Ravi built a status dashboard on the Agent SDK that tracks helper tasks. A helper he had marked as done suddenly appeared as running again under the identical ID, and he logged it as a bug. A colleague saw the same thing in the Claude Code task list with a helper that had failed.

Both are seeing a resumed subagent. A subagent is an assistant that works in its own context window, and resuming one starts a new run under the same agent ID. As a result, a subagent that had already failed or completed shows as running again in the task list and in the Agent SDK's task events.

Ravi's dashboard should therefore not treat completed or failed as final for an ID, and should let that ID's row return to running.